Lucía, a web consultant, returns from a week away to the Mac where her Claude Code agents run. She wants a quick look at how much room remains and what clutter has built up before deciding whether to clean anything.

With the MSApps Mac Agent Hygiene plugin from the Claude marketplace, the command for this is:

```
/hygiene-status
```

It gives a disk hygiene snapshot for that Mac. Four things are covered: free space, caches, stale worktrees and LaunchAgent state. Caches and stale git worktrees are what the plugin cleans up, since it clears regenerable caches and reaps stale worktrees that are clean and already pushed. The LaunchAgent is the part of the plugin that runs daily, so the snapshot also tells Lucía what state that part is in.